**Q: Which ways of logging in to Claude Code respect `forceLoginMethod`? And is it a hard block in the terminal?**

On Claude Code v2.1.212 or later, `forceLoginMethod` applies to the terminal, the VS Code extension, Agent SDK logins, `claude setup-token`, `/install-github-app`, and Claude apps gateway sign-in.

The terminal's interactive login screen is the place to be careful. On that screen, which developers reach through `/login` or during first-run onboarding, a value of `claudeai` or `console` makes Claude Code pre-select that method. Don't count on either value to block other logins there. To require that claude.ai logins belong to your organization, also set `forceLoginOrgUUID` in managed settings.